**I read "qualified" next to zero data retention for Claude structured outputs. Qualified how? Does that mean my prompts get stored?**

Your prompts are not stored, and neither are Claude's outputs. Structured outputs has qualified eligibility for zero data retention (ZDR), and two conditions come with it. The JSON schema is cached, for up to 24 hours since its last use, and it is the only thing cached. In addition, restrictions apply to Covered Models.

The same terms cover strict tool use, which you enable with `strict: true` on tools. Both features run through the same grammar pipeline, so one ZDR status describes them together.